A landscaper named Rosa has two complaints after a week of letting Claude Duet order for her. One charge made through her Shopify wallet puzzles her, and separately, Claude Duet kept finding the wrong item when she asked for garden gloves.

Each has its own route when Shop Pay, Shopify's wallet, is connected to Claude Duet (a research preview for Pro and Max plans in the US). Her question about the charge, like any question about her Shop Pay account, goes to [Shop support](https://help.shop.app/en/shop/report-issue/contact-the-shop-support-team). The trouble with Claude Duet itself gets reported in the chat: Rosa tells Claude Duet what happened, and it passes her report to Anthropic's team.

Refunds, returns, and problems with an order are a third case. The store she bought from handles those, so she would contact it directly.